**`reply_mode` has more than one writer**

`reply_mode` stores how Claude takes part in a Slack channel, and the Claude Tag API isn't the only thing that changes it. When a person chooses a mode in Slack or in claude.ai, that choice replaces the stored one. The replacement happens even in Claude Tag read-only mode. A value that an integration wrote earlier, such as `{"type": "automatic"}`, may be different on the next read. The Claude Tag API is available in beta to Claude Enterprise organizations only.